An operations analyst, Ren, wants his Claude Code add-on to scan a 30 MiB server log. His workaround is a shell script that chops the log into small files first, because loading the whole thing does not work.

The add-on is a mod, a plugin with event hooks. Its file methods, `$.fs.read` and `$.fs.write`, are limited to 4 MiB for one file. On Claude Code v2.1.326 or later, Ren can drop the script and read the larger file in parts by passing `offset` and `length`, both in bytes:

```js
const first = await $.fs.read(path, { offset: 0, length: 1048576 });
const second = await $.fs.read(path, { offset: 1048576, length: 1048576 });
```

Each call here asks for 1 MiB. Reading in parts concerns `$.fs.read`, and `$.fs.write` keeps its 4 MiB limit for one file.